`exp - iat >= 2 hours` is a Zoom requirement on Video SDK JWTs, as reported by the authorization reference in the partner-built Zoom plugin for Claude. Here `iat` is the issued-at timestamp and `exp` is the expiration timestamp. The reference backdates `iat` by 2 hours (7200 seconds) so that a token expiring 10 seconds after generation still meets the requirement.

```javascript
const iat = Math.floor(Date.now() / 1000) - 7200;
const exp = Math.floor(Date.now() / 1000) + 10;
```